Sofia is writing a C# server that fetches alerts and forecasts for an outdoor events planner who uses Claude for Desktop. Each of her functions builds its own web client and repeats the weather service's address.

The C# Model Context Protocol (MCP) quickstart weather server sets the client up in one place. In `Program.cs`, with `using System.Net.Http.Headers;`, it registers an `HttpClient` before `builder.Build()`:

```csharp
builder.Services.AddSingleton(_ =>
{
    var client = new HttpClient() { BaseAddress = new Uri("https://api.weather.gov") };
    client.DefaultRequestHeaders.UserAgent.Add(new ProductInfoHeaderValue("weather-tool", "1.0"));
    return client;
});
```

`BaseAddress` points at the National Weather Service API, and the User-Agent identifies the caller as `weather-tool` version `1.0`. The tool methods, functions the LLM can call with user approval, take the client as a parameter:

```csharp
public static async Task<string> GetAlerts(
    HttpClient client,
    [Description("The US state code to get alerts for.")] string state)
```